Priya is building a support dashboard in TypeScript on the Claude Agent SDK. Her agent has both built-in tools and tools supplied by a ticketing server, and she wants her log viewer to group calls by where each tool came from. Her hard-coded list of tool names keeps going stale.

The tool name itself carries the answer. In the TypeScript Agent SDK, tools from MCP (Model Context Protocol) servers have dynamic names of the form `mcp__<server>__<tool>`, with double underscores between the parts. Priya can test for the `mcp__` prefix and drop her list. The input type for all such tools is `McpInput`:

```typescript
type McpInput = {
  [k: string]: unknown;
};

function isMcpTool(toolName: string): boolean {
  return toolName.startsWith("mcp__");
}
```

A tool called `search` on a server called `tickets` would therefore appear as `mcp__tickets__search`, with arguments typed as `McpInput`.